**What should a Small Business plugin skill tell the owner when a QuickBooks payables aging summary shows a minus sign?**

It should say that the vendor holds a credit, and it should not report negative overdue money. Under Trap 6 of the QuickBooks report traps file in Anthropic's Small Business plugin, a negative figure anywhere in the accounts payable aging summary means that vendor credits were netted into the buckets. The file calls this rule the payables twin of a rule in the plugin's `ap-processor` skill, "a vendor total is a net figure," which applies the same reading to any aging source.